`client.beta.memory_stores.create` in the Python SDK creates a Claude Managed Agents memory store, a beta collection of text documents that an agent keeps across sessions. It takes a `name` and a `description`. The description is passed to the agent and tells it what the store contains.

```python
store = client.beta.memory_stores.create(
    name="User Preferences",
    description="Per-user preferences and project context.",
)
print(store.id)  # memstore_01Hx...
```

The returned `id` has the form `memstore_...` and is the value you supply when attaching the store to a session.